An architecture firm's onboarding portal shows Claude groups, members, roles, rate limits and keys on one admin screen. Following a move to Claude API version `2026-10-21`, several columns come up empty.

Admin API responses in `2026-10-21` omit the old names of renamed fields, so the portal must read the new ones. RBAC refers to the Admin API's groups and roles.

| Endpoints | Old | New |
| --- | --- | --- |
| RBAC groups (create, list, retrieve, update) | `roles` | `role_ids` |
| RBAC group members (list, add, removal response) | `group_id` | `rbac_group_id` |
| RBAC roles (list, retrieve) | `name` | `display_name` |
| Organization and workspace rate limits (list, response to setting a workspace's limits) | `group_type` | `group.type` |
| API keys (list, retrieve, update) | `workspace_id` | `scope` |

The last row needs more than a rename, since `scope` holds different values: a workspace's real ID in `scope.workspace_id`, or `{"type": "organization"}` for an organization key.